A consultation, in Claude Managed Agents (beta), is one mid-turn request from the primary thread to the advisor model, run in a thread of its own. Its price comes from the advisor model's rates. The tokens it consumes are visible in two places: the usage of the advisor thread, which isolates them, and the session's totals, which already include them alongside the rest of the session's tokens.